Priya, a backend developer, keeps five terminal tabs open with a Claude Code conversation in each. She keeps losing track of which one asked her a question and which one already finished.

Agent view in Claude Code replaces that tab juggling with one screen for background sessions, meaning conversations that keep running without a terminal attached. From her shell she runs:

```bash
claude agents
```

The screen shows what's running, what needs her input and what's done, and she can dispatch new sessions from the same place. Priya steps in only when a session needs her.

Agent view is in research preview. Its interface and keyboard shortcuts may change as the feature evolves, so the keys she learns today might differ later.